**Q: Can I talk to Claude Code instead of typing? I held the spacebar down and nothing got recorded.**

You can, but voice dictation has to be enabled in Claude Code before the `Space` key does anything for speech. Once it is on, `Space` is the dictation key. Hold it down and Claude Code records while you speak.

If keeping a finger on the key is awkward, switch to tap-to-toggle by running this command:

```
/voice tap
```

With that set, you tap `Space` to toggle recording rather than holding it. The dictation key is also rebindable, so you aren't stuck with `Space` if you would prefer a different key.